**Q: How do the escalation questions in the commercial-legal cold-start interview differ between a law firm, an in-house team and a public-sector lawyer?**

The cold-start-interview skill of the Commercial Counsel plugin (anthropics/claude-for-legal) branches on the practice setting you give it. Midsize and large firms are asked about their approval chain, their billing thresholds and who signs off above the user. In-house teams are asked about their escalation matrix, who the GC/CLO (general counsel or chief legal officer) is, and when something goes to the business. For legal aid offices and clinics, the questions turn to supervision: who supervises, and when a matter goes up to the supervising attorney. Government lawyers get questions adapted to the approval chain inside their agency or office.